Accelerate for Agentic Cloud Operations is a managed services offering from Caylent, a cloud consultancy that helps customers build and run systems on Amazon Web Services. It takes the architecture of Caylent Accelerate, the company's agentic delivery system used for migrations, and applies it beyond migration work. In this offering, Claude runs on Amazon Bedrock AgentCore.